**Q: Our PM wants a look-ahead note every week. What would the catalyst-calendar skill put in one?**

The catalyst-calendar skill in anthropics/financial-services tells Claude to generate a forward-looking weekly preview in three parts. It opens with this week's key events. An earnings entry gives the consensus EPS (earnings per share), the team's own estimate and the key metric to focus on, in this template:

```
1. [Day]: [Company] Q[X] earnings — consensus [$X EPS], our estimate [$X], key focus: [metric]
```

Entries for other events explain why they matter for specific stocks, while macro releases come with expectations and positioning. The second part is an early heads-up on important events next week. Position implications close the note.